Being barred from running, or from using its model, costs a thread its scripts in a Claude Managed Agents (beta) session with async tools. The server ends them and closes their calls, including those that wait on you, by writing error results. This differs from most stops, after which scripts remain open and keep working. The failure shows up as a `session.error` event with a `retry_status` of type `exhausted`, known as an `exhausted` error, and with either of these causes it is not a stop.